**Q: As an instructional designer, I'd like to know what principles Claude Academy is built on. Did Anthropic list them?**

It did. Anthropic's August 20, 2026 post, "Anthropic's approach to teaching and learning AI," sets out five learning design principles that the company says it adheres to in Claude Academy, its collection of AI courses, tutorials, and use cases:

1. AI education should increase human agency.
2. Mindsets matter.
3. Safe and effective AI use extends far beyond the interactions someone has with AI.
4. Learning takes effort.
5. Once you learn to use AI, it can supercharge your learning on any topic.